**Incident review: a token rotated on Friday, a tunnel down on Saturday**

*System:* an MCP tunnel on Claude Platform (research preview), installed on Kubernetes with the Anthropic Helm chart in manual mode, where `setup.enabled` is `false` and the tunnel token lives in the `mcp-tunnel-token` Secret.

*What happened.* An engineer opened the tunnel's detail page in the Claude Console, clicked **Rotate token**, and planned to update the cluster on Monday. The click invalidated the existing token immediately. On Saturday the tunnel pod was OOM-killed, restarted with the old token, and could not reconnect. An eviction or a node drain would have had the same result.

*Diagnosis.* The `mcp-tunnel` Deployment has two containers, and the on-call engineer read the logs of both:

```bash
kubectl -n mcp-tunnel logs deploy/mcp-tunnel -c mcp-proxy
kubectl -n mcp-tunnel logs deploy/mcp-tunnel -c cloudflared
```

*Fix.* The new token went into the Secret, and the Deployment was restarted:

```bash
kubectl -n mcp-tunnel create secret generic mcp-tunnel-token \
  --from-literal=tunnel-token='eyJ...' --dry-run=client -o yaml | kubectl apply -f -
kubectl -n mcp-tunnel rollout restart deploy/mcp-tunnel
```

*Follow-ups.*

1. Run both commands promptly after clicking **Rotate token**. The exposure lasts until the Secret is updated and the rollout completes.
2. Evaluate programmatic access, the mode in which the chart's setup component authenticates to the Tunnels API through Workload Identity Federation. It suits stricter availability requirements because the chart handles rotation atomically. Rotation there takes two things together: a higher `tunnel.tokenVersion` in `values.yaml`, and `--set setup.force=true` on `helm upgrade`, since the setup component re-runs on upgrades only when forced. Federation also leaves no API token to revoke.